**Risk flags in the cash-flow-snapshot skill**

The cash-flow-snapshot skill, part of Anthropic's small-business plugin in the knowledge-work-plugins repository, builds a 30/60/90-day cash forecast with a confidence band around each window. The lower edge of that range is the low-band estimate. Once the forecast exists, the skill tells Claude to scan for conditions that push the low-band estimate negative or create a liquidity crunch, and to write a one-line flag for each. No more than five flags are kept, ranked by severity with the largest dollar impact first.

The skill names four kinds of flag. A late-payer risk arises when a customer's habitual lateness moves an invoice out of its window, as in the skill's example of a customer who pays 18 days late, shifting a USD 8,400 invoice from the 30-day window to day 48. A thin data warning marks a customer with too few payments on record, so the band falls to the default ±30%. A no-connector warning notes that the run uses CSV data only, without real-time AP (accounts payable) or recurring cost data, so bands are wider than normal. The fourth kind is the payroll crunch.

A payroll crunch flag sets the payroll amount against low-band cash on hand just before payday, calculated as the opening balance plus inflows minus outflows, and states the shortfall risk. It needs a sourced opening balance. That requirement matters for businesses on MYOB: the skill draws receivables and payables from MYOB, but MYOB is read-only and holds no bank or cash balances at all, so the opening balance must never be taken from it.